A security reviewer named Tomás is reading a colleague's Terraform pull request. It sets up a rule that exchanges CI identity tokens for Anthropic access, but it says nothing about who the tokens are addressed to. He asks whether a token meant for some other service would be accepted.

The setting in question is `match.audience` on the `anthropic_federation_rule` resource in the Anthropic Terraform provider, which is in public beta. It is compared with the JWT's `aud` claim, the token's audience. Leaving it out does not turn the check off: the `aud` claim must still equal Anthropic's expected audience for that issuer. Setting `audience` overrides that default with the value given. The comparison is an exact match, and when `aud` is an array, any one element may match. Tomás approves the omission, and confirms the rule also has `claims`, because `audience` alone would not be a sufficient match.